The Claude API versioning policy allows new event types to be added to Messages API streams. The known server-sent event names, including `message_start`, `content_block_delta`, `message_stop`, `ping` and `error`, are therefore not a closed list. Code that consumes a stream should handle an unknown event type gracefully, so that the arrival of an unfamiliar event name does not break the integration.